**`Error: claude native binary not installed.` on macOS**

`Error: claude native binary not installed.` was the failure that Claude Code's background service produced, before v2.1.257, when it started on a macOS npm installation during a self-update. While replacing the binary, npm lays down a placeholder, and the start ran that placeholder. Claude Code v2.1.257 fixed this by having the start wait for the install. The background service is what Claude Code starts for opening or dispatching background sessions, which are managed in agent view (`claude agents`, research preview).